A summer intern's market overview slide says there are "a bunch of" competitors, "tons of" demand and a "huge" opportunity. Her manager asks what those words should be in a deck that goes to a client.

The IB Terminology Reference handles each of these size and quantity words. It is a guide to investment banking (IB) wording in the ib-check-deck skill of the pitch-agent plugin, found in Anthropic's anthropics/financial-services GitHub repository. According to its table, "a bunch of" is replaced by "multiple" or "numerous". "Tons of" is replaced by "substantial", or it is quantified. "Huge" is replaced by "significant", or it is quantified as well. The intern could therefore write "numerous competitors" and "substantial demand", and give the size of the opportunity as a figure if she has one.